Token numbers for an extended thinking request to Claude Sonnet 5.5 are available at two moments in the Anthropic Python SDK. After the call, `response.usage` gives the real `input_tokens` and `output_tokens`. Before the call, the input size can be learned by passing the model and the same message list to `client.messages.count_tokens` and reading `input_tokens`. In a Claude Cookbook run, both input figures were 102.

```python
import anthropic

client = anthropic.Anthropic()
messages = [{"role": "user", "content": "List every valid ordering of the five talks."}]

before = client.messages.count_tokens(model="claude-sonnet-5-5", messages=messages)
response = client.messages.create(
    model="claude-sonnet-5-5",
    max_tokens=16000,
    thinking={"type": "adaptive", "display": "summarized"},
    messages=messages,
)
print(before.input_tokens, response.usage.input_tokens, response.usage.output_tokens)
```